**Scope injection in SEP-2207**

Scope injection is a security consideration raised by SEP-2207, the Model Context Protocol (MCP) refresh token proposal created 2026-02-04. It concerns MCP clients that add `offline_access`, the scope for explicitly requesting a refresh token, to their authorization requests. Such clients should ensure two things: that the addition doesn't interfere with other scope-related logic, and that it doesn't create unexpected authorization prompts.